**Can my gateway collect the whole model response before handing it to Claude Code?**

Buffering would be simpler for us: wait for the upstream to finish, then return everything at once. Claude Code gets the same content in the end, right?

Don't buffer. Claude Code consumes a streaming inference response one event at a time, as the events arrive, so how your LLM gateway relays the stream shows up directly in what the user sees. A gateway that holds the response until it is complete makes Claude Code stall.

Relay events as the upstream produces them. There is a related risk: Claude Code aborts a streaming response when no bytes have reached it for longer than its streaming idle timeout.